`previous_message_id: null` is the value passed in the `diagnostics` object on the first turn of a Claude Messages API conversation that uses cache diagnostics, the feature that explains prompt cache misses. On that turn the response's `diagnostics` field is always `null`, and `usage.cache_read_input_tokens` is normally zero because the cache is being written, not read. Nothing needs troubleshooting. In the Anthropic Python SDK, the first-turn argument to `client.beta.messages.create` looks like this:

```python
diagnostics={"previous_message_id": None},
```